**List Agents with curl on the Claude API**

List Agents, a Managed Agents beta endpoint, can be called on the Claude API with a single curl command aimed at `https://api.anthropic.com/v1/agents`. The command sets `anthropic-version` to `2026-10-21`, sets `anthropic-beta` to `managed-agents-2026-04-01`, and passes the API key from the `ANTHROPIC_API_KEY` environment variable as a bearer token in the `Authorization` header.

```bash
curl https://api.anthropic.com/v1/agents \
    -H 'anthropic-version: 2026-10-21' \
    -H 'anthropic-beta: managed-agents-2026-04-01' \
    -H "Authorization: Bearer $ANTHROPIC_API_KEY"
```